The ai-governance-legal cold-start-interview skill records any shadow AI it surfaces, meaning AI in use beyond approved tools, in the use case registry with this tag:

```
[UNDOCUMENTED — NEEDS TRIAGE]
```

The triage skill then picks those entries up. The skill's reasoning is that a registry calibrated only to formal deployments, while unapproved tools keep running, is "a registry that lies." For a company that is both builder and deployer, the skill establishes which side is currently the larger governance surface area and goes deep there first.